A first-year graduate student, Mei, wants to run her single cell samples by chatting with Claude. She has never signed up for anything at 10x Genomics and worries that she must ask her advisor to pay for an account first. Any user with a 10x Cloud Analysis account can access the 10x Genomics integration in Claude, and that account can be created for free. Mei creates one, downloads the Claude Desktop App, installs the 10x Genomics desktop extension from Settings > Extensions, and authenticates with the new account. If she uses Claude through a Team or Enterprise organization that restricts extensions with the Desktop Extension Allowlist, an Organization Owner has to add the extension to the team before she installs it.